**Q: Which immigration and housing documents does the legal-clinic setup treat as common?**

The `cold-start-interview` skill in the legal-clinic plugin (anthropics/claude-for-legal) includes a table of common clinic documents by practice area. For immigration it names four: the asylum application (I-589), motion to change venue, client declaration and FOIA request. For housing it also names four: the eviction answer, demand letter, repair request and motion to stay. The table appears in Part 5 of the interview, where the supervising professor is asked which 3-5 documents students draft most often in each practice area. The documents identified there become the template set for `/draft`, the plugin's drafting command.